At a gelato shop, the counter tablet's assistant combines serving instructions that seldom change with a flavor sheet retrieved fresh every day. Its developer asks whether that justifies a second reuse marker.

It does. Prompt caching on the Claude Messages API usually works with a single cache breakpoint (a `cache_control` field on a content block), and just three situations call for more:

- Sections update at different frequencies and should be cached independently, like rarely changing system instructions and retrieved (RAG) context that changes daily.
- A growing conversation moves the breakpoint 20 or more blocks beyond the last cache write, which puts the earlier entry outside the lookback window.
- Cost optimization requires explicit control over what is cached.

The shop matches the first. The developer adds `"cache_control": {"type": "ephemeral"}` to the instructions block and to the flavor-sheet block, so the daily update leaves the instructions' cache valid.